**How Claude schedules tool calls, and how to change it**

Claude's latest models do not wait for one tool call to finish before starting an unrelated one. When calls are independent, meaning that no call needs another's output, these models issue them in parallel. In research they fire off several speculative searches together. They also open multiple files at once to build context faster and run bash commands side by side, which can even bottleneck system performance.

The behavior responds to prompting in both directions. Unprompted, the success rate at parallel calling is already high, and an explicit instruction can lift it to about 100 percent. A prompt for this purpose, often wrapped in `<use_parallel_tool_calls>` tags, gives three rules:

1. Issue every independent tool call in parallel.
2. Call tools one after another when a call's parameters depend on an earlier result.
3. Never fill in placeholders or guess at missing parameters.

For the opposite need, such as a machine that struggles under concurrent bash commands, one sentence reduces parallel execution:

```text
Execute operations sequentially with brief pauses between each step to ensure stability.
```

Placement matters on one model in particular. On Claude Fable 5.1 in long agent loops, send the parallel-calls instruction as a turn-scoped system message after each round of tool results.